**`usage.cache_creation`**

`usage.cache_creation` is a Claude API response field that splits `cache_creation_input_tokens`, the number of tokens written to the prompt cache on a request, by TTL (time to live). It has two counts:

- `ephemeral_5m_input_tokens` for writes with a 5-minute TTL
- `ephemeral_1h_input_tokens` for writes with a 1-hour TTL

The breakdown helps explain writes you did not expect. For example, server tools such as web search add a 5-minute write of their own when a request already uses caching.